The Purview compliance PowerShell module lets an admin pull a tenant's Microsoft Purview sensitivity labels and their GUIDs, which Claude for Office `access_policies` statements match on. The module is installed once, after which the admin connects and runs `Get-Label`. No app registration is needed, because it uses Microsoft's first-party sign-in.

```powershell
# One-time: Install-Module ExchangeOnlineManagement
Connect-IPPSSession -UserPrincipalName admin@theirtenant.com
Get-Label | Sort-Object Priority | Format-Table Priority, DisplayName, Name, Guid, ParentId
```